**Q: I'd like to spawn a cautious reviewer and a free-running builder in Claude Code, each with its own permission mode from the start. What do I put in the spawn prompt?**

Nothing in the prompt will do that, because Claude Code's experimental agent teams don't support per-teammate permission modes at spawn time. A new teammate starts with the mode of the lead, the main session that spawns it. That includes `bypassPermissions` mode, which `--dangerously-skip-permissions` turns on, so a lead running in that mode passes it to new teammates. One exception is a lead in `dontAsk` mode, whose new teammates start in Manual mode (for split-pane teammates, on Claude Code v2.1.317 or later). Once a teammate is running, `Shift+Tab` cycles its mode, though an in-process teammate can run in the lead's mode instead.